DejaVu Sans Bold for headers and DejaVu Sans for body text is the font pairing that Anthropic's theme-factory skill assigns to its Modern Minimalist theme. The two roles therefore share the DejaVu Sans name, with the bold version marking headers. The theme-factory skill is one of the skills for Claude published in the anthropics/skills repository on GitHub.